**Fastest way to fire off a new Claude chat on a Mac from another app?**

Use quick entry, the Claude Desktop feature on macOS that opens Claude from anywhere. With its shortcut enabled, double-tap the Option key in any application; that is the default shortcut. A text box appears. Type your message, then press Enter or click the arrow icon, and it goes to Claude as a new chat. If you changed the shortcut to Option + Space or a custom combination in settings, use that instead. Claude Desktop must be running, though the background is fine, and your Mac needs macOS 12 or later.